**Q: Claude Code opens file after file just to locate where a type or function is defined. Any way to make it go straight there?**

If your project is in a typed language, install a code intelligence plugin for Claude Code. With one in place, Claude can jump directly to a definition instead of reading through many files until it finds the right one.

Note the condition: this advice applies to typed languages. The plugin addresses a different need from a CLI or an MCP server. Those bring in information from another system, such as an issue tracker, while a code intelligence plugin helps Claude navigate code that is already in your repo.